Seventeen Claude models can reason about a tool result mid-loop, with no beta, in Messages API requests on the Anthropic-hosted variant of Microsoft Foundry. By family, they are Claude Haiku 5.5; Claude Sonnet 4.6, 5, 5.5 and 5.6; Claude Opus 4.6, 4.7, 4.8, 5, 5.5 and 5.6; Claude Fable 5, 5.1 and 5.2; and Claude Mythos 5, 5.1 and 5.2. Someone comparing this with Claude Models on Google Cloud (Google managed) finds no difference in model coverage. The capability is interleaved thinking, and the platform is named Microsoft Foundry (hosted on Anthropic).